**Planning review: a latency wish list for a Managed Agents project**

A team running a Claude application on Managed Agents brought four ideas to planning. The reviewer's comments follow each one.

*Idea 1: copy the tuning checklist from our other Claude service.*
Filter it first. Which latency levers exist depends on the platform, and a framework such as Managed Agents or the Agent SDK sets many of them itself. Mark each item as set by the framework or controlled by the application's code, and plan work on the second group.

*Idea 2: count on caching for a faster start.*
The logic is sound as far as it goes, because time to first token, the delay before a response starts, includes reading the uncached part of the prompt. The payoff in seconds can nevertheless be too small to see. Enter it as something to measure, with no promised number.

*Idea 3: rework the agent loop.*
Confirm under idea 1 that this is yours to change. If it is, expect either outcome, since altering a loop can lengthen a task as well as shorten it. That two-way risk is part of why no latency lever on the Claude API is treated as free.

*Idea 4: ignore the slow internal tool, since it is not the model.*
Reverse this one. Tool execution adds to wall-clock time, as do the network, queues, a compaction, a rate-limit retry and the application's own processing. Cutting time outside the model is one of the five ways to shorten a task, along with fewer calls, a shorter time to first token, fewer output tokens and faster output.

*Outcome.* Ideas 2 to 4 proceed as experiments, each timed beside the current setup in the same run and checked against the project's eval.